**Worked example: a customer's first visit with Claude Managed Agents memory (Python, beta)**

A retailer wants its assistant to keep a shopper's preferences. It already has `client = Anthropic()` and `store`, an empty memory store (a named container for text files) made for this customer.

No session can start without an agent, meaning the model, system prompt and tools, and an environment, meaning the container it runs in. Both are reusable, so these two calls happen once and serve later customers too.

```python
environment = client.beta.environments.create(
    name="shopping-demo",
    config={"type": "cloud", "networking": {"type": "limited"}},
)
agent = client.beta.agents.create(
    name="Personal Shopper",
    model="claude-sonnet-4-6",
    system="You are a personal shopping assistant for a retail brand.",
    tools=[{
        "type": "agent_toolset_20260401",
        "default_config": {
            "enabled": True,
            "permission_policy": {"type": "always_allow"},
        },
    }],
)  # agent.id starts with agent_
```

The session brings the pieces together. The store goes in `resources`, and its `instructions` guide Claude's use of this store in this session only.

```python
session = client.beta.sessions.create(
    agent={"type": "agent", "id": agent.id, "version": agent.version},
    environment_id=environment.id,
    resources=[{
        "type": "memory_store",
        "memory_store_id": store.id,
        "access": "read_write",
        "instructions": "Check it at the start of every conversation "
                        "and update it whenever you learn something new.",
    }],
)
```

Talking to the agent means exchanging events. Open the stream, send the message within it, and collect text until the session is idle.

```python
with client.beta.sessions.events.stream(session.id) as stream:
    client.beta.sessions.events.send(session.id, events=[{
        "type": "user.message",
        "content": [{"type": "text", "text": "I wear a size medium."}],
    }])
    for event in stream:
        if event.type == "agent.message":
            for block in event.content:
                if block.type == "text":
                    print(block.text)
        elif event.type in ("session.status_idle", "session.status_terminated"):
            break
```